An estimated baseline cost is the figure a Claude API cost audit starts from when spend per task is inferred from the code instead of measured. It should be sanity-checked against any monthly bill that is known. When the estimate and the bill diverge, the usual explanation is multi-turn history growth: the conversation history gets longer over successive turns, and an estimate based on a single turn misses it.